**SDK thread helper: replayed async results match the originals**

The thread helper in the Claude SDK can replay a conversation on a Messages API message thread (beta header `message-threads-2026-08-12`), resending it in a new thread. Async tool results pass through that replay untouched. A running result goes out as your code first sent it, and so does a late result. One limit applies: messages given to a helper call that failed before a response started are dropped, so those need sending again.